A spreadsheet lookup at a scuba-trip planner returns no matches. An analyst is pairing Anthropic's investigation requests with the storage folders that hold the flagged messages, using the workspace as the join key.

The two sides use different identifiers. In an Enterprise Frontier Safeguards (beta) Safety Case file, the JSON request that Anthropic writes to the Case bucket, the workspace shows up in two forms:

| Where | Messages name a workspace | Messages name no workspace |
| --- | --- | --- |
| `workspace_id` | ID such as `wrkspc_01AbCdEfGhJkLmNpQrStUvWx` | `null` |
| Folder in `transcripts[].object_key` | The workspace's UUID | `default` |

A key on Amazon S3 reads like `transcripts/flagged/4da8b33b-8235-3151-ffb5-1e5cc2230505/...`, with no `wrkspc_` ID in it. The analyst doesn't need the join at all: each entry's `object_key` already gives the location of that message's Transcript, the readable copy of the prompt and response.